**Q: Continue vs. resume in the Claude Agent SDK: same thing?**

Same outcome, different lookup. Both options reopen an existing session (the saved conversation history) and add new turns to it. They differ in how the session gets chosen.

Continue looks up the most recent session in the current directory, so you have nothing to track. It suits an app that runs one conversation at a time. You set it as `continue_conversation=True` in Python or `continue: true` in TypeScript.

Resume goes to exactly the session you name. You pass a specific session ID to `resume`, and keeping track of that ID is your responsibility.